# Questions and answers on the two Claude apps gateway sign-in limits

**How do I tell which limit developers are hitting?**
Since v2.1.274, each has its own message. The `device_verify` limit makes the gateway's verification page say `Too many attempts came from your network`. The `device_authorization` limit makes Claude Code say `The gateway is limiting sign-in attempts right now`. In both cases the gateway's log has a `sign-in refused` line that names the setting.

**What do raised limits look like?**
This `gateway.yaml` block fits 10,000 developers sharing 4 egress addresses and signing in evenly across an hour. Each address carries 2,500 people, roughly 420 per 10 minutes, and doubling with rounding up gives 1,000.

```yaml
rate_limits:
  device_authorization: { max: 1000, window_seconds: 600 }
  device_verify: { max: 1000, window_seconds: 600 }
```

**Why not set `device_verify` far higher and forget it?**
It is the defense against someone guessing a sign-in code that belongs to another developer. Raise it just enough for your estimate. The value above leaves guessing impractical, because codes last only 10 minutes and consist of 8 characters from an alphabet of 20.

**Can the limits be reduced later?**
Yes, provided your identity provider issues refresh tokens, since Claude Code then renews sessions without a visible sign-in. Lacking refresh tokens, developers must sign in again each time `session.ttl_hours` passes. Keep both limits raised in that case, and count those recurring sign-ins when you size them.